Business Walkthroughs is section 4 of the Modernization Brief that the code-modernization plugin's `modernize-brief` command writes, and it is the part non-technical approvers read. For each persona flow listed under `flows` in `topology.json`, it gives a short table: the persona, what happens in business language, which legacy modules implement it, and which phase replaces each. If there are no flows, Claude is told to derive 2–3 from the entry points and mark them as needing confirmation by an SME (subject-matter expert).